At a print-on-demand shop, a developer has traced a failed secret save to an old rule that blocks three hosts, one of them the label printer vendor that Claude now has to call. The question is how to free one host and keep the other two closed.

In the Claude Tag API (beta, Claude Enterprise organizations only), the failure is `credential_host_restricted`, status `400`, and the rule is a domain entry in a Bundle. A host that isn't needed can simply be dropped from the credential request. This one is needed, so the developer first confirms that lifting the block is safe everywhere the entry's Bundle applies.

Next comes an update of the entry that lists only the two hosts that stay blocked; a wildcard covering the vendor would be replaced the same way. An entry with no hosts left to block is deleted. If the API refuses, the change is made in claude.ai.